**Our app lets people branch a chat, roll back to a checkpoint, or fix a typo in their last message. Do I have to rebuild all that for Claude Fable 5.2?**

No. Preserved thinking, the Claude API check that matches each replayed `thinking` block against the conversation before it, treats none of those as edits. Branches, restored checkpoints, rewinds, regenerates, retries and an edited-and-resubmitted latest turn are all Tier 0 and need no fix. Server-side threshold compaction and context editing qualify too, because the check compares the conversation as you sent it. A model switch is also no prefix edit, although a separate model check decides whether the current model can read a given block. Leave all of these out of your break report.